**Annotated listing: a first `count_tokens` call in Python**

The short program below prints how many tokens the file `CLAUDE.md` takes on the Claude model `claude-opus-5-6`. It uses the Anthropic Python SDK.

```python
from anthropic import Anthropic

client = Anthropic()
resp = client.messages.count_tokens(
    model="claude-opus-5-6",
    messages=[{"role": "user", "content": open("CLAUDE.md").read()}],
)
print(resp.input_tokens)
```

**The import and the client.** `Anthropic` is the SDK's client class, and `client = Anthropic()` creates the object through which the request is made.

**The method.** `client.messages.count_tokens` is the Python SDK's name for the Claude API's token counting endpoint, `POST /v1/messages/count_tokens`. That endpoint is the accurate way to size a prompt or a file for Claude. A reader who works in TypeScript will find the same operation in camel case, written `await client.messages.countTokens({model, messages})`.

**The `model` argument.** Token counts are model-specific, so this value must be the ID of the model that will later run inference on the text. The listing passes `claude-opus-5-6` because that is the model the file is meant for. An application that sends its requests to another Claude model puts that model's ID here.

**The `messages` argument.** The text to be measured goes inside a list of messages. One entry is enough for a file: a dictionary with `"role"` set to `"user"` and `"content"` set to the string that `open("CLAUDE.md").read()` returns. A prompt held in a variable can take the place of the file's contents.

**The result.** The response carries the number in its `input_tokens` field. Python reads it as `resp.input_tokens`, and the TypeScript SDK exposes it under the same name, `.input_tokens`.